The tool call test on the setup page is the checkpoint in a certificate option change on an MCP tunnel in Claude Enterprise. The second install, which uses the new option, has to pass it before you continue. Only after the pass do you move any added hosts and remove the first install. The exception is the case where the first install had to be removed early, before the second was set up.